An individual measurement in the Allotrope Simple Model (ASM) carries its sample and its instrument settings with it: alongside the measurement fields, it holds a `sample-document` and a `device-control-aggregate-document`. The Field Classification Guide in the instrument-data-to-allotrope skill of Anthropic's bio-research plugin shows these measurements as entries of the array `measurement-document[]`. That array sits together with `measurement-time` and aggregate-level metadata inside the `measurement-aggregate-document`.